**Which entry do I add to `tools` so my Managed Agent can run dynamic workflows? I tried looking for a `Workflow` tool.**

It isn't a `tools[]` entry. The `Workflow` tool belongs to Claude Code's own dynamic workflows, a different feature with a similar name. In Claude Managed Agents (beta), dynamic workflows, programs the agent writes to run many agents in phases, are switched on through the top-level `multiagent` field of the agent. In Python:

```python
agent = client.beta.agents.create(
    name="Document reviewer",
    model="claude-opus-5-6",
    system="You review documents. For a large set, start a workflow run that reviews them in parallel.",
    multiagent={"type": "multiagent_20261001", "workflows": {"type": "enabled"}},
)
```

The `system` line tells the agent when to start a run. Add a budget to the session as well. Amazon Bedrock doesn't accept this type.